**We're planning to equip an agent with 20 Agent Skills. What does that cost in context before the user says anything?**

About 2,000 tokens, working from the figure of roughly 100 tokens per Skill. What loads at startup is Level 1 metadata: the `name` and `description` fields from each Skill's YAML frontmatter. For example:

```yaml
---
name: pdf-processing
description: Extract text and tables from PDF files, fill forms, merge documents. Use when working with PDF files or when the user mentions PDFs, forms, or document extraction.
---
```

This metadata is always loaded, whether or not the Skill ends up being used, and it goes into the system prompt. The 100-token number is approximate. The `SKILL.md` body and any bundled files are not part of that startup cost.